An IT administrator supports a team with a mix of Macs, Linux workstations and Windows laptops. He has to hook the same in-house tool up to Claude for Desktop on each machine, and on one Mac the settings file he was looking for isn't there at all.

Claude for Desktop reads its MCP servers (Model Context Protocol servers, programs that give it tools) from a file named `claude_desktop_config.json`. The location depends on the operating system. With VS Code installed, these commands open it:

```bash
# macOS
code ~/Library/Application\ Support/Claude/claude_desktop_config.json

# Linux
code ~/.config/Claude/claude_desktop_config.json
```

```powershell
# Windows
code $env:AppData\Claude\claude_desktop_config.json
```

Another text editor works too. If the file doesn't exist, as on that Mac, he has to create it at that path himself. He then lists the server under the `mcpServers` key, saves the file and restarts Claude for Desktop.